**Listing a memory store returns items that aren't files**

*Python SDK, Managed Agents memory store. Some results from `memories.list` have a path and nothing else. Bug?*

That is expected. In Claude Managed Agents memory stores (public beta), `client.beta.memory_stores.memories.list(store.id, ...)` returns two kinds of entries mixed together. A `Memory` entry has `type: "memory"` and represents one stored text file. A `MemoryPrefix` entry has `type: "memory_prefix"` and carries just a `path`; it is a directory-like node that shows up when you list hierarchically. The items you noticed are those prefix nodes. Treat them as folders rather than documents, and check `type` on every entry before reading fields that belong to a memory.